# Porting note: carrying EFS workspace settings from Python to other SDKs

A provisioning tool for Enterprise Frontier Safeguards (EFS, in beta) often starts in Python. This is the Admin API call that attaches an activated customer-owned bucket to an existing workspace, sent as `POST /v1/organizations/workspaces/{workspace_id}`:

```python
client = anthropic.Anthropic()

workspace = client.beta.organization.workspaces.update(
    "wrkspc_01AbCdEfGhJkLmNpQrStUvWx",
    inference_data_privacy={
        "safeguards_storage": {
            "type": "external",
            "external_storage_id": "estrg_01SDCCSbTxrXDpWc1phhtcfK",
        },
        "human_review": {"type": "disabled"},
    },
    betas=["efs-2026-10-01"],
)

privacy = workspace.inference_data_privacy
if privacy and privacy.safeguards_storage:
    print(f"safeguards_storage: {privacy.safeguards_storage.type}")
```

The identical settings also work in a Create Workspace request, which produces a workspace with the bucket already attached. The settings object is spelled differently by language:

| SDK | Name |
| --- | --- |
| Python | `inference_data_privacy` |
| Java, PHP | `inferenceDataPrivacy` |
| C#, Go | `InferenceDataPrivacy` |

Three behaviors should survive the port.

1. **Guard the read.** Check that the privacy object and its `safeguards_storage` are both present before you read `type`.
2. **Keep the create path as a fallback.** Attaching a bucket to a workspace on Legacy Zero Data Retention (ZDR) moves that workspace to EFS. When the update fails and its `message` says that the workspace can't move to your own storage, create a workspace with the bucket attached. The new workspace uses EFS even in an organization that has Legacy ZDR.
3. **Exempt one result from retries.** A create request that returns `workspace_created_incomplete` has already made the workspace, so a retry loop must not send it a second time.